**Q: When I ask Claude Cowork for a deliverable, which details about the result should I spell out?**

Four of them, according to Anthropic's Claude Cowork Product Guide, which advises being specific about the output. Format is the file or text type, such as markdown, docx, xlsx or pdf. Length might be one page, three bullets or a full brief. Audience is who will read it: your manager, an exec or your team. The fourth is tone. One of the guide's sample prompts, a Q2 board update, ends with "One page, no jargon," which sets the length and the style of language in four words, and it also points Claude Cowork to earlier weekly updates as a reference for tone.